**Q: Can I get traces out of Claude Managed Agents sessions, or only plain Messages API calls? We're a Ruby team, if that matters.**

Both can be traced. OpenTelemetry export launched in beta on October 14, 2026, and it let developers follow Messages API requests and Claude Managed Agents sessions in their own observability platform.

Spans have two origins. The Claude SDK emits them in Ruby, as well as in Python, TypeScript, C#, Go, Java, and PHP. The API can also supply spans, but that takes a setup step: add an OpenTelemetry destination in the Claude Console.